The Sumble plugin for Claude, a company research plugin in the Claude marketplace, provides four tools named for organizations and technologies: `FindOrganizations`, `EnrichOrganization`, `MatchOrganizations` and `SearchTechnologies`. They appear among the 23 tools on Sumble's marketplace listing, which says that users can research any company from Claude and see what technologies an organization uses.